**How to save or change your personal connector choice in Slack (Claude Tag)**

Personal connectors are tools on your own claude.ai account, such as email or a calendar. Claude prompts you before using them for a task you request in a Slack channel. You can answer each time or save an answer.

**Step 1: Pick the behavior you want to keep.** Two answers on the prompt can be saved.

- **Allow** runs the task in auto mode. Claude uses your connectors as needed and comes back to you before posting anything that looks sensitive.
- **Allow with review** runs the task and puts every result in front of you for approval before it reaches the channel.

The third answer, **Don't allow**, covers only the current request. Claude leaves your connectors unused for it, and a later request can bring the prompt back.

**Step 2: Select the checkbox first.** On the prompt, select **Use this choice for future requests** before you choose **Allow** or **Allow with review**. The saved answer applies to future tasks in every channel, so it isn't limited to the one where you saved it.

**Step 3: Expect no prompt afterward.** With a choice saved, Claude begins a task you @-mention it for without showing the prompt.

**Step 4: Change it later if needed.** Open the Claude app in Slack and select the **Home** tab. It offers three settings:

- **Auto mode**
- **Ask every time**
- **Allow with review**

**Ask every time** is the setting you have before you save any choice.